Unlike a planned change, where the old key stays published until its tokens expire, a leak of the key that signs agent tokens on self-hosted Claude Managed Agents calls for dropping it immediately. Publish a set with a new key alone, leave the leaked one out of `published_key_files`, and clear the cache on your web host. Restart all servers with the new agent identity key, then look in each server's log for that key's ID under `signing_key_id`.